A trivia-night host bot relays streamed answers to a chat room. Its handler reads `delta.text` from every delta, and it began failing in marathon sessions after automatic history summarizing was switched on.

That feature is threshold compaction (Messages API, beta), and its summary travels in a different delta type. In the Python SDK, a `content_block_start` event with `event.content_block.type == "compaction"` marks the beginning. The summary arrives in a `compaction_delta`, under `delta.content`, while `text_delta` uses `delta.text`:

```python
with client.beta.messages.stream(
    betas=["compact-2026-01-12"],
    model="claude-opus-5-6",
    max_tokens=16000,
    messages=messages,
    context_management={"edits": [{"type": "compact_20260112"}]},
) as stream:
    for event in stream:
        if event.type == "content_block_start":
            if event.content_block.type == "compaction":
                print("Compaction started...")
        elif event.type == "content_block_delta":
            delta = event.delta
            if delta.type == "compaction_delta":
                print(f"Compaction complete: {len(delta.content or '')} chars")
            elif delta.type == "text_delta":
                print(delta.text, end="", flush=True)
```

Reading the summary as `delta.content or ''` keeps the handler working when the content is empty.